**A research agent that must keep its numbers**

A biotech analyst has an agent on the Claude API reading reviews of model organisms for aging research. The conversation gets very long, and she needs the figures and the reading progress to survive when the history is shortened.

Compaction with a custom prompt fits. Compaction replaces older conversation with a summary once context crosses a trigger. In Python the configuration is:

```python
context_management={
    "edits": [{
        "type": "compact_20260112",
        "trigger": {"type": "input_tokens", "value": 150_000},
        "instructions": (
            "Summarize this research agent transcript. Preserve every "
            "quantitative lifespan figure and effect size with its "
            "source organism, and note which documents have been read "
            "and which remain. Wrap the summary in <summary></summary>."
        ),
    }]
}
```

Here `trigger` fires at 150,000 input tokens. The `instructions` text fully replaces the default summarization prompt, so it states the task, the details to keep and the wrapping tags.